Access Transparency is not guaranteed to be retroactive. The feature, which records views by Anthropic personnel on the Compliance API Activity Feed, covers human access to content written to the Claude API on or after the organization's enrollment date. Events for access to content written before enrollment might still appear, but Anthropic does not guarantee coverage for that older content.